More than 23 million legal documents (stated as 23M+) from 160+ jurisdictions can be made available to Claude through a single MCP server, according to one Claude marketplace listing. The plugin making that claim is Legal Data Hunter, and its marketplace page carries an "Add to Claude" link.